Cache diagnostics can clear a request of any change while the prompt cache still misses. On the Claude Messages API this looks like a `null` in the response's `diagnostics` field next to a low or zero `usage.cache_read_input_tokens`, on a turn that supplied a real `previous_message_id`. The two requests match, but no cache entry existed to be read. There are two explanations: the entry had already expired, or the prompt is shorter than the minimum cacheable length.